**Which code execution versions can be listed as callers**

Only three of the four code execution versions in the beta Claude Messages API can be named as a tool's caller. Those three are `"code_execution_20250825"`, `"code_execution_20260120"` and `"code_execution_20260521"`, and `"direct"` completes the list of four permitted values. The version dated 20250522, `code_execution_20250522`, is absent from it. These values go in the optional `allowed_callers` array, which both the bash definitions and the code execution definitions accept.

```json
{
  "type": "bash_20241022",
  "name": "bash",
  "allowed_callers": ["code_execution_20260521"]
}
```